To learn how much traffic its websites receive, how well they perform and how visitors interact with the site or the Services, Anthropic relies on one category of cookie that is not required for delivering those Services. Its role is to improve performance rather than to supply basic functionality such as authentication. Anthropic calls this category analytics cookies, alongside its necessary cookies and marketing cookies.